# Reading a `SessionThread` object

Every agent that works in a Claude Managed Agents multiagent session (beta header `managed-agents-2026-04-01`) does so in a thread, a context-isolated event stream with its own history. The API describes each one as a `SessionThread`, and its fields answer three questions.

## Where does the thread belong?

`GET /v1/sessions/{sid}/threads` returns the primary thread, which is the session-level stream, together with the others. The primary thread is the entry whose `parent_thread_id` is null. `workflow_run_id` has a value only when the thread belongs to a dynamic workflow run.

## Which agent runs in it?

The `agent` field takes one of three shapes.

| Thread | Content of `agent` |
|---|---|
| Ordinary | A resolved config snapshot: `id`, `name`, `model`, `system`, `tools`, `skills`, `mcp_servers`, `version` |
| Advisor (consulted mid-turn) | Two fields only: `{"type": "advisor", "model": ...}` |
| Agent defined by a workflow or the coordinator | The `inline` form |

The `inline` form starts from the session agent's config, drops `id`, `version` and `multiagent`, and supplies the defined agent's own `name`, `description` and `system`. Because both the advisor and `inline` shapes lack `id`, the thread's own `id` is the field that is present on all three kinds.

## What has it consumed?

`stats` and `usage` are optional, so either may be missing. Where `usage.list_cost` appears on threads, the figures show each thread's share but do not add up to the session's cost. Two effects cause the gap: the session figure also includes session running time, and each figure is rounded on its own. The authoritative cost is the session-level `usage.list_cost`.